An escape-room company's puzzle-testing agent was supposed to work only from the clue files it was given, yet it turned out to have web access. The developer had configured its tools in Claude Managed Agents with one line, `{ "type": "agent_toolset_20260401" }`, and assumed the web was opt-in.

That bare entry enables all eight built-in tools: `bash`, `read`, `write`, `edit`, `glob`, `grep`, `web_fetch` and `web_search`. The recommended starting point has the two web tools off, each listed explicitly in `configs`, the array of per-tool overrides:

```json
{
  "tools": [
    {
      "type": "agent_toolset_20260401",
      "default_config": { "enabled": true, "permission_policy": { "type": "auto" } },
      "configs": [
        { "name": "web_fetch", "enabled": false },
        { "name": "web_search", "enabled": false }
      ]
    }
  ]
}
```

The six file and shell tools stay available. If a later job calls for the web, the developer flips only the needed tool to `enabled: true`.